**Q: I've supervised plenty of projects and like concrete thresholds. Does the bio-research plugin's risk assessment skill give any numbers for when a risk profile looks bad?**

It does. Anthropic's skill scores each assumption from 1 (very likely) to 5 (very unlikely), and three of its warning signs concern scores and timing. One is having risk level 5 assumptions more than 2 years out. Another is having more than 3 assumptions at risk level 4-5. The third is about ordering: the highest-risk assumptions sit at the end of the timeline. A plan with four assumptions scored 4 or 5, for instance, would cross the second threshold, while a plan with exactly three would not.